Marco, a freelance photographer, has a finished portfolio made of plain static pages. He needs somewhere to put it online, and the developer friend helping him wants their own system to receive event notifications from Porkbun instead of checking by hand.

Both needs fall within the Porkbun MCP server, Porkbun's official plugin in the Claude marketplace, which exposes the Porkbun v3 API as native tools for AI agents. With it, an assistant can provision and deploy Secure Static Hosting, which is Porkbun's static hosting offering. Provisioning sets the hosting up, and deploying puts the site on it.

The same server lets the assistant subscribe to signed webhooks, meaning notifications sent to an address of the user's choosing that carry a signature. Marco and his friend can arrange both from the assistant.